Cursors in the Claude Code Analytics API are opaque tokens, returned in `next_page` and sent back through the `page` parameter. Each one encodes the position of the last record delivered, which keeps pagination stable even while new data arrives. A pagination session, meaning the run of requests that steps through one result set, also maintains a consistent data boundary, so records are neither missed nor duplicated. The API supports this cursor-based approach for organizations that have large numbers of Claude Code users.